**Q: I only have six documents to give the claude-for-legal law-student setup. Am I right that my profile gets marked somehow if I bring too few?**

A: Yes. The materials intake of the law-student plugin's cold-start-interview skill aims for 10 to 20 items, such as past outlines, graded essays, old exams, MBE sets, syllabi and papers. If fewer than 10 materials were shared, the skill adds a `LIMITED DATA` flag to the practice profile it writes, so six documents would trigger it. According to the plugin's README, downstream skills will be thinner until more material is added. The README also singles out old exams from the same professor as especially worth bringing.